**Port 6276 and pre-registered redirect URIs**

When an identity provider (IdP) accepts only redirect URIs registered in advance, terminal-based logins to an MCP server need `http://127.0.0.1:6276/oauth/callback` on that list first. Registering it a single time is enough, because the default stays the same between runs. Port 6276 belongs to a loopback listener kept separate from the web app's, which lets a web Inspector keep running without a collision. The address is the default callback that the MCP Inspector CLI and TUI have in common.